**Can I paste `{"city": str}` or my zod shape straight into a Claude Managed Agents tool definition?**

Rewrite it as JSON Schema. Those shorthands belong to the Claude Agent SDK: `{"city": str}` is what Python's `@tool` decorator takes, and `{ city: z.string() }` is the zod shape that TypeScript's `tool()` takes. Claude Managed Agents (beta) describes the same tool as an entry of type `custom` in the agent's `tools` list, with the arguments under `input_schema`. In Python:

```python
agent = client.beta.agents.create(
    name="weather-agent",
    model="claude-opus-5-6",
    tools=[
        {
            "type": "custom",
            "name": "get_weather",
            "description": "Get the current weather for a city.",
            "input_schema": {
                "type": "object",
                "properties": {"city": {"type": "string"}},
                "required": ["city"],
            },
        }
    ],
)
```

The name and description carry over unchanged from the SDK definition, and `city` becomes a string property listed in `required`.